A language-tutoring startup hosts its own agent server on AWS. The developer has confirmed that the server can read Amazon Bedrock's list of models, and the newly released Claude model is in it. Saving an agent that names the model still returns `model is not supported`.

An ID mismatch can explain this. On a self-hosted Claude Managed Agents server, agents name models by their Claude API IDs and the server translates them for the provider. With `inference.provider` set to `bedrock`, the server may not find a model newer than its release if Amazon Bedrock lists it under another ID. One example is a model with no Bedrock inference profile whose ID starts with the server's `model_id_prefix` setting.

She compares the listed ID with her `model_id_prefix`. If the model is listed under another ID, the fix is to map the model ID and restart the servers.